`client.init` prepares the Zoom Meeting SDK Component View client and is called before `client.join`. In the example from the Zoom plugin's "Custom Meeting UI (Web)" guide, it receives four options: `zoomAppRoot` set to the DOM element with the ID `meetingSDKElement`, `language` set to `'en-US'`, and both `patchJsMedia` and `leaveOnPageUnload` set to `true`.

```javascript
await client.init({
  zoomAppRoot: document.getElementById('meetingSDKElement'),
  language: 'en-US',
  patchJsMedia: true,
  leaveOnPageUnload: true,
});
```